**Briefing: Explore in Claude (beta)**

Anthropic's Claude changelog announced Explore on December 9, 2026. Explore is a new page for finding and building on artifacts that coworkers share, and it launched in beta on web and desktop. The changelog files it under Claude's Artifacts feature. Dashboards and calculators are two examples of the artifacts that coworkers share there.

**What people do there.** Someone who finds a coworker's artifact on Explore has two options. The first is to use it as is. The second is to choose Make your own, which produces a private copy that the person can change with Claude.

**How an artifact gets listed.** The person listing it does two things: shares the artifact with their company and keeps the Show on Explore setting on. One consequence is worth knowing before sharing. When a coworker makes their own version of the artifact, that version may include the original artifact's files and any saved data that the coworker can see.

**Who has it.** The beta covers eligible Team and Enterprise plans, and the starting state differs between the two. Team plans have Explore on by default. Enterprise plans have it off until an owner turns Explore on in Organization settings, so members of an Enterprise organization depend on that step before the page is active for them.